A report that starts with a summary and an overall status, moves through metrics, wins and ongoing work, and ends with risks, decisions and upcoming priorities follows this sequence of Markdown headings:

```markdown
### Executive Summary
### Overall Status: 🟢 On Track / 🟡 At Risk / 🔴 Off Track
### Key Metrics
### Accomplishments This Period
### In Progress
### Risks and Issues
### Decisions Needed
### Next Period Priorities
```

Above them sit the author, the date and a title giving the project or team and the period. This layout is the output template of status-report, a skill in Anthropic's Operations plugin.